**What is `setup.force` for in the MCP tunnel Helm chart, and when do I actually need it?**

It makes the setup component run again during an upgrade. In Anthropic's chart for MCP tunnels (research preview on Claude Platform), the setup component is the part that authenticates through Workload Identity Federation and fetches the tunnel token. An ordinary `helm upgrade` skips it; the component re-runs on upgrades only when forced.

Token rotation with programmatic access needs that re-run. Increment `tunnel.tokenVersion` in `values.yaml`, then upgrade with the flag:

```bash
helm upgrade mcp-tunnel \
  oci://us-docker.pkg.dev/anthropic-public-registry/charts/mcp-tunnel \
  --version 2.1.0 \
  -n mcp-tunnel \
  -f values.yaml \
  --set setup.force=true
```